A product designer on Windows is setting up her Cardputer-Adv. While the flashing tool installs, a warning scrolls by about a folder that isn't on PATH, the list of directories Windows searches for programs. She wants to know whether she must stop and repair this before going further.

For the m5-onboard skill in the cwc-makers plugin, she can continue. On Windows, `pip install --user esptool` places the esptool executable in `%APPDATA%\Python\Python3XX\Scripts\`. When that directory is missing from PATH, pip prints the warning she saw, and other tools don't pick up the install.

The skill anticipates this case. Its `detect.py` script looks in that directory directly as a backstop, so onboarding still works with PATH unfixed. The warning matters only if she later invokes esptool outside the skill or uses other tools that need to find it.